While tidying up after an install, the team behind a property-management assistant finds an entry under **Certificates** on its Claude Enterprise MCP tunnel's page that matches none of its fingerprints. Nobody remembers adding it. One developer suggests removing it and moving on.

An unexplained certificate authority (CA) calls for two stages. First, the team works with an Owner to follow the procedure for revoking an unused certificate. That procedure begins by ruling out an old CA that an install still serves.

Second, if the CA is still unexplained after that check, the team also follows the response for a compromised MCP tunnel. This applies even when the Owner has already revoked the CA. A setup token's holder can add a CA until the token is revoked or expires, and revoking the token doesn't remove what it added.